**Worked Example: An Agent-Written Pull Request in CodeRabbit**

Suppose that an engineering team uses CodeRabbit, the Claude-powered code review platform in the Claude Marketplace, and an AI coding agent opens a pull request (PR), a proposed code change awaiting review. Four CodeRabbit capabilities bear on that PR.

The first concerns comprehension. An engineer who did not write the change can turn to the semantic diffs, logic diagrams and visual walkthroughs that CodeRabbit provides, which exist to help a team see what AI shipped.

Bug finding is the second. CodeRabbit reviews every PR with AI, aiming to catch critical bugs before production, and because the review is agent-agnostic, it is not tied to the particular agent that wrote this change. According to CodeRabbit's Claude Marketplace listing, this review is the most thorough and finds critical issues that others miss.

Third come the team's own standards. Any custom pre-merge checks and code guidelines that the team has set are enforced automatically. Had a human engineer written the same PR, those checks and guidelines would apply in the same way, since they cover both human-written and agent-written code.

The fourth capability is shared team context. CodeRabbit keeps persistent records of decisions, conventions and the intent behind past PRs. Its listing says that these records keep every engineer and agent aligned across sessions and codebases.